**Q: Outlook on the web, Chrome 136. Claude won't edit my open draft or read the attached spreadsheet. Browser issue?**

It may well be. In Outlook on the web, Chrome or Microsoft Edge at version 137 or earlier can leave Claude for Outlook unable to search your mailbox, read attachments, or change a draft you have open. Version 136 falls inside that range.

Update the browser to the latest version and then restart it. If you cannot update it yourself, ask your IT administrator.

Should the trouble continue in a current browser, look at content blockers next. Some of them, such as ad blockers, have the same effect.